Problems in a Model Context Protocol (MCP) server are better found during development than after it has been deployed. They can go unnoticed when the server is built locally on one transport and shipped on another, because the behavior differences between stateful and stateless modes can be significant. A developer who works locally with the standard I/O transport and plans to deploy with HTTP transport should therefore run tests over HTTP transport, matching what production will use.